**Finding deprecated MCP features and how to move off them**

*Is there a list of what's being phased out of the Model Context Protocol? And will I be told what to switch to?*

Yes on both counts. The Model Context Protocol (MCP) keeps a deprecated features registry, which lists the features that are currently Deprecated, meaning still in the specification but scheduled for removal. Each Deprecated feature also documents a migration path, or else states that none is required. That second case matters: a deprecation doesn't always come with migration steps, but the feature has to say so when none are needed. To audit an MCP client or server, compare the features it uses against the registry, then follow the migration path documented for each match.